A developer building a PDF summarizer has two prototypes. One uploads a document first and refers to it later, and the other packs the document into the request. For a comparison table, she assumes that both routes have the same data handling status on Claude Platform.

They differ on HIPAA. PDF support is HIPAA eligible only for PDFs sent inline through the Messages API, and the eligibility does not extend to PDFs sent through the Files API. An inline PDF travels in the request, as in this Python block, where `pdf_data` is the base64-encoded file:

```python
{
    "type": "document",
    "source": {
        "type": "base64",
        "media_type": "application/pdf",
        "data": pdf_data,
    },
}
```

Her upload prototype calls `client.files.upload` and then uses a source with `"type": "file"` and a `file_id`. That is the Files API route, so her table should mark only the inline prototype's route as HIPAA eligible.